`check-gateway`, a command of `cma-server` in self-hosted Claude Managed Agents, sends an MCP gateway valid and invalid agent tokens (JWTs that name an agent).

```bash
./cma-server check-gateway -config check-gateway.yaml -agent agent_011CYm1BLqPXpQRk5khsSXrs \
  -url https://mcp-gateway.example.com/tickets
```

Pass `-agent` an ID that the gateway allows, and run under `sudo` if root owns the key. Build `check-gateway.yaml` from only the server's `mcp` and `agent_identity` sections, adding `limits.mcp_call_timeout` if the server sets it. Point `key_file` at the key on the machine running the command, for example `./agent-identity/signing-key.pem`.